**Self-built EFS bucket. Which encryption and lifecycle mistakes make Test setup fail?**

For Enterprise Frontier Safeguards (EFS, in beta) customer-owned storage on Amazon S3, the Claude Console's **Test setup** fails in these cases:

- Default encryption names the KMS key by an alias name.
- Default encryption names it by an alias ARN.
- Default encryption names it by a bare key ID.
- One of the CloudFormation template's required lifecycle rules is absent.
- The bucket has some other rule that expires objects.

The fix for the first three is to use the key ARN. For the last two, copy the lifecycle rules from the template, which you download in the **Connect storage** dialog, and add none of your own.